Fewer than 50 transactions is the threshold at which a revenue or partner tag counts as low-volume when ERP rules are designed for a crypto organization on Tres Finance. Tags under that line are meant to share one generic income account that acts as a catch-all, unless the user wants dedicated rules for them. The figure appears among the Step 5 consolidation principles of `tres-erp-rule-suggestions`, a skill in the TRES Finance plugin for Claude Code.